# Design note: approval and input review for brokered MCP tool calls

**Context.** Our Model Context Protocol (MCP) host is gaining programmatic tool calling. The model writes a script, a sandbox runs it, and the host acts as a broker that relays each function call from the sandbox to an MCP server.

**Principle.** For spec purposes the broker remains the MCP host. A tool call is not exempt from policy because a script issued it.

**Decision 1: one confirmation policy.** Sandbox-originated calls get the same human-in-the-loop confirmation policy as direct tool calls. We rejected a design in which the user approves the script once and everything it does afterward is permitted. Approving a script is not blanket approval for each tool call that it makes at runtime.

**Decision 2: categorical grants for loops.** A script that files one ticket per unique error may call the same tool many times. A host may offer a categorical approval instead of prompting on each iteration, for example "allow `ticketing_createIssue` for this script run". The grant removes repeated prompts but does not remove the check: the broker must still evaluate every call against the grant.

**Decision 3: review data that crosses servers.** Scripts often pass one server's result into another server's tool, as when log messages become ticket titles. A tool result from one server is untrusted input to the next. The broker applies to brokered calls the same input-review policy that it applies to direct ones.

**Rejected shortcut.** One proposal relied on truncating the sandbox's output to contain data leaks. Output truncation alone does not prevent exfiltration, so it cannot replace input review at the broker.